`cptinstall.exe -uninstall` is the command that the Zoom plugin's deployment guide prescribes when the share function of a Zoom Windows Meeting SDK app stops working after an upgrade. The guide traces the problem to old CPT components that are still registered. The command is run with administrator privileges, before the new version is installed:

```cmd
cptinstall.exe -uninstall
```